**Getting an agent to work on your data**

To put a hosted agent to work on a dataset in Claude Managed Agents, an application first pairs the agent definition with a container template called an environment. It supplies the data as attached resources, sends events such as a user turn, and reads the stream of events that comes back. The running instance produced by agent plus environment, which holds the resources and receives the events, is called a session.